Keeping the agent and environment is the default advice for the assistant-ui × Claude Managed Agents quickstart, since both are durable and get reused, and sessions cost little whether archived in the sidebar or not. Someone who wants everything gone archives the resources keyed `./agents/spreadsheet-analyst.md` and `./environments/spreadsheet-analyst.yaml` in `claude-lock.json`, then deletes that file so a later `ant apply` starts anew. The `ant` CLI's archive commands do the work:

```bash
ant beta:agents archive --agent-id "$(jq -r '.resources["./agents/spreadsheet-analyst.md"].id' claude-lock.json)"
ant beta:environments archive --environment-id "$(jq -r '.resources["./environments/spreadsheet-analyst.yaml"].id' claude-lock.json)"
rm claude-lock.json
```